Claude Fable 5 produces professional-grade output in enterprise workflows, a category that includes documents, slides, spreadsheets, and financial analysis. It also follows the instructions that it is given and stays within the scope of the request. Enterprise workflows are one of the specific areas in which Claude Fable 5 shows improvement when compared with Claude Opus 4.8.